A price change was blocked, and a backend engineer new to the project needs to find where in the code limits get checked. For the merchant-mcp-server in Anthropic's anthropics/commerce-agents repository, the MCP server that a hosted merchant agent calls, guardrails run at two points. The first is when the backend stages a change, handled by `ChangeLedger` in `merchant_agent.changes`. The second is `check_apply_change` in `merchant_agent.gates`; the live write tool `apply_change` re-checks guardrails. A change is therefore checked when it is prepared and again before it goes live, and she should look in both modules. For the full list of what the executor enforces, the repository's `docs/safety.md` is the document to read.